**Q: I'm an admin. We deploy Claude Desktop with our own model provider. Will users get the prompt to keep renamed folders connected? And what about scheduled tasks?**

If your organization deploys Claude Desktop with its own model provider and doesn't host sessions on its own servers, Claude Desktop doesn't ask about renamed or moved folders, even on macOS 14 or later.

Scheduled tasks are a separate exception: while Claude is running a scheduled task, Claude Desktop doesn't show the prompt either.

In both situations Claude can't reach the folder after it's renamed or moved. Tell users to connect the folder to the session again from its new location.